**So I've set up my first Zoom WebSocket subscription, and I'm getting zero events. How do I go about figuring out what's wrong?**

Begin with the topics. The WebSockets troubleshooting guide in the partner-built Zoom plugin for Claude recommends confirming in Marketplace which event topics you subscribed to, then generating an event that you actually subscribed to. This addresses a common cause the guide names, which is testing something that doesn't match the subscribed topics.

Next, look at what reaches your client. The guide advises logging the raw incoming messages and validating your parsing. Seeing the messages before your code interprets them lets you check whether events are arriving and whether your parser handles them correctly.